Keeping dynamic routing while confining it to a geographic area costs 10 percent above the global endpoint price on Claude Models on Google Cloud (Google managed). The endpoint type that does this is the multi-region endpoint, available next to global endpoints from Claude Haiku 4.5, Claude Opus 4.5, and Claude Sonnet 4.5 onward. A third type has the same 10 percent premium and is offered for Claude Sonnet 4.6 and earlier models: the regional endpoint.